`memory_sync_interval` and `memory_sync_deletions` are the two memory settings that `EnvironmentWorker` accepts for self-hosted Claude Managed Agents sandboxes (beta). The first governs how far apart memory store syncs are, and the second governs whether local deletions reach the store. Those are the Python names. Pass them at whatever point your code constructs the worker, a webhook handler included. The `ant` CLI worker always runs with the default values.